A craft brewery tracks kegs in a Java application, and its developer wants Claude to call a stock lookup without hand-writing the request cycle. She also wants a cap on rounds and can't tell which builder gets which setting. The Java SDK's tool runner for the Claude API, in beta, uses two nested builders:

```java
BetaToolRunner runner = client.beta()
    .messages()
    .toolRunner(ToolRunnerCreateParams.builder()
        .initialMessageParams(MessageCreateParams.builder()
            .model(Model.CLAUDE_OPUS_5_6)
            .maxTokens(1024)
            .addUserMessage("How many stout kegs are left?")
            .addTool(kegStock)
            .build())
        .maxIterations(10L)
        .build());
```

The inner `MessageCreateParams` builder describes the request: model, token limit, user message and tools, with `kegStock` being her own tool passed to `.addTool(...)`. The outer `ToolRunnerCreateParams` builder wraps it through `.initialMessageParams(...)` and holds the loop bound, `.maxIterations(10L)`. The resulting `BetaToolRunner` is iterated with `for (BetaMessage message : runner)`.